**Finding every tool run in a trace**

Wen is tuning a research assistant and wants a list of its slowest tools. So far he has wrapped tool functions in hand-written timers, which can't see the tools that the API runs.

OpenTelemetry tool spans cover both sides, because the Anthropic SDK and the Claude API emit them. Their kind is `INTERNAL`, and each name is a fixed prefix, a space, and the tool's name:

```text
anthropic.tool_use <tool>
anthropic.mcp_tool_use <tool>
anthropic.custom_tool_use <tool>
```

An example is `anthropic.tool_use bash`. The prefix depends on the type of tool: the first is for Messages API server tools and the Managed Agents agent toolset, the second for MCP tools, and the third for application-defined tools that a tool runner runs. Wen's query should match all three prefixes.